**How to turn on OpenTelemetry tracing in the Anthropic Python SDK (beta)**

These steps follow the Claude Cookbook setup of October 13, 2026, which needs Python 3.11+.

**1. Install the recording packages.** The `anthropic` package depends only on `opentelemetry-api`, an interface package that records nothing by itself. Add `opentelemetry-sdk` and an exporter:

```
pip install -qU "anthropic>=1.14.0" opentelemetry-sdk opentelemetry-exporter-otlp-proto-http python-dotenv
```

**2. Provide credentials.** Set `ANTHROPIC_API_KEY` or create a profile with `ant auth login`. The client `anthropic.Anthropic()` finds either one on its own.

**3. Build a tracer provider.** A tracer provider creates spans (timed steps with attributes) and hands them to span processors, which pass them to exporters. One provider can hold several processors. The code below keeps spans in memory for printing and also sends them to a backend over OTLP (OpenTelemetry Protocol), but only when `OTEL_EXPORTER_OTLP_ENDPOINT` is set.

```python
import os
import anthropic
from opentelemetry import trace
from opentelemetry.exporter.otlp.proto.http.trace_exporter import OTLPSpanExporter
from opentelemetry.sdk.resources import Resource
from opentelemetry.sdk.trace import TracerProvider
from opentelemetry.sdk.trace.export import BatchSpanProcessor, SimpleSpanProcessor
from opentelemetry.sdk.trace.export.in_memory_span_exporter import InMemorySpanExporter

provider = TracerProvider(resource=Resource.create({"service.name": "otel-cookbook"}))
memory_exporter = InMemorySpanExporter()
provider.add_span_processor(SimpleSpanProcessor(memory_exporter))
if os.environ.get("OTEL_EXPORTER_OTLP_ENDPOINT"):
    provider.add_span_processor(BatchSpanProcessor(OTLPSpanExporter()))
trace.set_tracer_provider(provider)

client = anthropic.Anthropic()
```

**4. Register the provider early.** Calling `trace.set_tracer_provider()` makes the provider global, and the SDK emits into the global provider. That is why the client above takes no tracing arguments. The registration has to run before the first call you want traced.